**A Claude Code subagent runs but its hooks don't**

When a project-level subagent in Claude Code does its work while the hooks in its frontmatter never fire, look in the debug log for an error describing how to trust the folder. Having trusted a parent directory doesn't satisfy the requirement, nor does running in a `-p` session, which makes this check tighter than the one applied to settings-file hooks. The missing step is accepting the workspace trust dialog for the folder that holds the agent file.